**Q: As an estimator, how do I tell which rate Claude for Manufacturing actually used to price a job?**

Check the internal artifact. The plugin puts each rate's source next to its value there, so that an estimator can see which route priced the job. For a labor rate, the source reads as one of these:

- `MFG_LABOR_RATE` means the rate came from the environment variable, which wins whenever it is set.
- *plant profile (confirmed)* means the skill used a rate that the plant confirmed.
- *plant profile (placeholder)* means it used an unconfirmed value, which also carries the label "placeholder rate — not confirmed".

A rate that is not set anywhere doesn't price the job, and the line it feeds is blocked.